**`json.loads(response)` doesn't give me my moderation results. What am I meant to pass it after calling Claude?**

Pass the text of the reply, not the response object. In the Anthropic Python SDK, the result of `client.messages.create` has a `content` attribute made up of blocks, each with a `type`. For batch content moderation, where Claude is told to answer with only a JSON object of violations, take the first block of type `"text"` and parse its `text`:

```python
import json

text_block = next(block for block in response.content if block.type == "text")
assessment = json.loads(text_block.text)
```

After that, `assessment["violations"]` holds the flagged messages, each with `id`, `categories` and `explanation`. To keep the text parseable, include this instruction in the moderation prompt: "Do not include markdown formatting or code fences in your response."